**Design note: handling absent and masked attributes in Claude Code events**

Our dashboard ingests Claude Code's OpenTelemetry events. Several attributes are conditional, so the schema treats them as nullable and the panels follow these decisions.

**Mode changes.** `claude_code.permission_mode_changed` carries `from_mode` (values such as `"default"`, `"plan"`, `"acceptEdits"`, `"auto"`, `"bypassPermissions"`) and `to_mode`. Its `trigger`, for example `"shift_tab"`, `"exit_plan_mode"`, or `"auto_gate_denied"`, is missing for some changes, such as when the SDK calls `setPermissionMode()`. A null `trigger` gets its own bucket and isn't flagged as bad data.

**Mode per tool call.** Claude Code logs only some mode changes, among them `Shift+Tab` cycling, SDK `setPermissionMode()` calls, plan approval in the terminal, and leaving auto mode when it's no longer available. The per-call panel therefore groups by `permission_mode` on `tool_decision` (Claude Code v2.1.301 or later) and doesn't replay change events.

**Authentication.** `claude_code.auth` arrives when `/login` or `/logout` completes, with `action` set to `"login"` or `"logout"`, `success` set to `"true"` or `"false"`, and an `auth_method` such as `"oauth"`. `error_category` appears on failure, and `status_code` appears only for HTTP failures, as a string. No column is reserved for the raw error message, because it is never included.

**Plugin-provided MCP servers.** On `claude_code.mcp_server_connection`, `plugin_id_hash` and `plugin.name` exist when `is_plugin` is `true`. Grouping by `plugin.name` would merge third-party plugins, since each reports the literal `"third-party"` unless `OTEL_LOG_TOOL_DETAILS=1`; plugins from official Anthropic marketplaces and the built-in bundle are named. We group by `plugin_id_hash`, a stable hash of plugin name and marketplace that doesn't expose the name. These two attributes reach our backend and are not sent to Anthropic.